**I've looked all over our Claude Enterprise settings and can't find a switch for project tags. We don't plan to use them. How do we disable the feature?**

To turn project tags off, reach out to your account team. The beta feature, which lets you label projects with codes like `cost_code` and report spend by them, is on automatically for eligible organizations, with no setting to turn on.

You may not need to do anything, because project tags don't change anything until an Owner creates a tag. Creating one requires the Primary Owner or Owner role, or a custom role with Owner access, so people who can only edit projects can't start the feature on their own.